**I saw Base44 on the Code w/ Claude 2026 lineup and I don't know their story at all. Did they stay independent and just hire their way up?**

No, Base44 was acquired by Wix. The description of its Code w/ Claude 2026 session, "From one person to 80: Scaling a hypergrowth engineering org with Claude Code," traces the company from one engineer to hyper-growth in three steps. First came the acquisition by Wix, then Base44 absorbed a wave of new engineers, and after that it was, in the description's words, "shipping faster than any reasonable hiring plan could carry." Hiring alone therefore does not explain the pace in this account, which credits Claude Code with keeping the team moving.